# Troubleshooting: MCP elicitations in Claude Managed Agents on Amazon Bedrock

These entries cover the `agent.mcp_elicitation` event in the Claude Managed Agents beta on Amazon Bedrock. An elicitation is an MCP server's request that a person act, such as signing in at a link, before a tool call can finish. The client answers with a `user.mcp_elicitation_response` event.

**The tool call fails and no elicitation event ever appears.**
Check the session's `created_by` and the agent's gateway. Two conditions must both hold: a person created the session, and its agent names a gateway that takes that person's token. On every other session, such as one created by a `role_actor`, a tool call whose MCP server asks for an elicitation ends with an error result.

**The tool call has been waiting for hours.**
This is expected when nobody has answered. There is no time limit and no default answer. The call resumes or ends only when a response is sent or a `user.interrupt` reaches the thread.

**An answer was sent after an interrupt and nothing happened.**
The interrupt already ended the tool call with an error result. From then on, the service applies no answer to that elicitation.

**The session no longer takes the answer.**
Answering is possible only while the session accepts events. A session that is terminated or archived accepts none.

**The send-events response showed the answer, but the event list does not.**
The two hold different things. The response to a send-events request returns the event for every answer, including one that the service did not apply. The event list keeps only the answer that was applied, so use the list to learn which answer took effect.